To let a user tune a shadow color or an accent color in an interactive design explorer, Claude supplies separate sliders for hue, saturation and lightness. That is the control prescribed for color decisions by the design-playground template, which guides playgrounds about visual design. The template ships with the playground skill of the Playground plugin, hosted in the anthropics/claude-plugins-official repository on GitHub.